**Financial Close and ITGC templates compared**

Of the four pre-built test step templates in the sox-testing skill (Revenue Recognition, Procure to Pay, Financial Close and ITGC), two are compared here. The skill is part of the finance plugin in Anthropic's knowledge-work-plugins GitHub repository, and step 5 of its workflow tells Claude to provide the template that fits the control area in a SOX 404 test. Financial Close concerns period-end close and reporting controls. ITGC means IT general controls, covering access, change management and operations.

| Step | Financial Close | ITGC |
|---|---|---|
| 1 | Verify account reconciliation completeness and timeliness | Test user access provisioning and de-provisioning |
| 2 | Test journal entry approval and segregation of duties | Verify privileged access reviews |
| 3 | Verify management review of financial statements | Test change management approval and testing |
| 4 | Test consolidation and elimination entries | Verify batch job monitoring and exception handling |
| 5 | Verify disclosure checklist completion | Test backup and recovery procedures |

Each template has five steps, but they examine different things. The close template looks at accounting work: reconciliations, journal entries, financial statements, consolidation and disclosures. The ITGC template looks at systems, devoting two steps to access, one to changes, and two to batch jobs and backups. Both include an approval test and a review test. In the close these are journal entry approval and management's review of the statements, and in ITGC they are change management approval and privileged access reviews.

According to the skill, it assists with SOX compliance workflows without giving audit or legal advice, and its workpapers should be reviewed by qualified financial professionals before use in audit documentation.